**My Go cleanup job compares `ExpiresAt` with the current time, and it flags Claude files that I never gave an expiry as long expired. What's going on?**

Your job is seeing a zero value. In the Anthropic Go SDK, the `ExpiresAt` field of Claude Files API metadata is the zero `time.Time` when the file has no expiry. It doesn't describe a real moment at which the file lapsed. It means that no expiry exists for that file.

Test for the zero `time.Time` before comparing against the clock, and treat that case as "no expiry". An expiry comes from setting `ExpiresInSeconds` in `anthropic.FileUploadParams` at upload. Use `client.Files` with no beta header, which requires Go SDK 1.65.0 or later.